Event IDs and delivery timestamps are the two things to log when processing Zoom WebSockets events. Handlers should also be idempotent, giving the same result if an event is handled more than once, and any assumption about the order of events deserves care. This advice comes from the Zoom plugin, a partner-built Claude plugin in anthropics/knowledge-work-plugins, whose "WebSockets 5-Minute Preflight Runbook" lists it in step 5, "Confirm Event Processing Semantics".